**Why the origin of a Claude plugin matters**

Installing a Claude plugin can mean running software on your computer that has permissions equal to those of any other program you launch, so install only what comes from a source you trust. The component responsible is the local MCP server that some plugins contain. It is active in Claude Code and Claude Cowork and inactive in chat. Members of an Enterprise organization may find tighter limits, because their admin can switch off local MCP servers altogether or narrow the list of installable plugins.